At the logistics company where Tomás just started as a backend engineer, all web traffic passes through a corporate proxy. His browser works, but the Claude Code install command on his Linux workstation can't connect.

The fix is to tell the shell where the proxy is before the installer runs. Tomás sets two environment variables, `HTTP_PROXY` and `HTTPS_PROXY`, and gives both the proxy's address. If he doesn't know the URL, his IT team can supply it, or he can look in his browser's proxy settings. On macOS or Linux the sequence looks like this, with his real address replacing the example:

```bash
export HTTP_PROXY=http://proxy.example.com:8080
export HTTPS_PROXY=http://proxy.example.com:8080
curl -fsSL https://claude.ai/install.sh | bash
```

The order matters: both exports come first, so the Claude Code installer then runs through the proxy.